Four events end the keep-going mode that a person can request for a long worklist: a task gets worse, a route moves on a task the change should not touch, a check is skipped, or a run errors. Until one happens, each change that holds, with no task worse in any rep and no such route moved, is treated as kept, and Claude records its check-in in `PLAN.md` and moves on. Claude may not offer the mode until the first change has been through a full check-in. The rule is part of Anthropic's single-agent-loop skill in anthropics/single-agent-loop-kit.